# Worked Example: Previewing Savings Before Sending

A developer has a long agent conversation and wants to know how much tool result clearing would shrink it. Tool result clearing (`clear_tool_uses_20250919`) is part of context editing, a beta feature of the Claude API that drops old tool results before the prompt reaches Claude. The token counting endpoint accepts a context management configuration, so the effect can be measured ahead of time.

In the Python SDK, with `messages` holding the conversation so far:

```python
response = client.beta.messages.count_tokens(
    model="claude-opus-5-6",
    messages=messages,
    betas=["context-management-2025-06-27"],
    context_management={
        "edits": [
            {
                "type": "clear_tool_uses_20250919",
                "trigger": {"type": "input_tokens", "value": 30000},
                "keep": {"type": "tool_uses", "value": 5},
            }
        ]
    },
)

saved = response.context_management.original_input_tokens - response.input_tokens
```

Suppose the endpoint returns:

```json
{
  "input_tokens": 25000,
  "context_management": {
    "original_input_tokens": 70000
  }
}
```

`original_input_tokens` is the size before any clearing, and `input_tokens` is the size afterward. Subtracting gives 45,000 tokens saved.

Both settings in the edit shaped that outcome. The 70,000-token prompt exceeded the 30,000-token `trigger`, so clearing activated. Under the default `trigger` of 100,000 input tokens, the same prompt would have stayed below the threshold. The threshold could also have been written in `tool_uses`. Meanwhile `keep` preserved the 5 most recent tool use/result pairs, where the default would preserve 3. The removed pairs were the oldest ones, since the API clears from the earliest interaction forward.